# Troubleshooting: a session token still verifies after the session is over

**Applies to:** Claude Code self-hosted environments, in public beta on Team and Enterprise plans.

**Symptom.** A cloud session has finished, yet your internal service still accepts the JWT that the session held in `CLAUDE_CODE_SESSION_ACCESS_TOKEN`, or a credential issued in exchange for it still works.

**Cause.** This is expected. Your service verifies the token offline, using the keys from Anthropic's JWKS endpoint, and that check says nothing about the session's current state. A token with a good signature remains valid up to its `exp` timestamp, whatever happened to the session in the meantime. There is no list to consult either, because Anthropic doesn't publish a revocation feed for session tokens. Tokens last four hours by default and eight at most.

**Fix: bound what you derive.** Give every internal credential an expiry no later than the token's `exp`. A shorter one is also fine. In Python, with `payload` holding the verified claims and one hour as an example ceiling:

```python
import time

expires_at = min(payload["exp"], int(time.time()) + 3600)
```

**Fix: make actions traceable.** If your logs show only the creator, you can't tell which of their sessions acted. Audit as the session by storing two more claims next to the creator identity:

- `ccr:session_id`, the session ID in `cse_...` form
- `jti`, the token's unique identifier

With both recorded, an unexpected request can be tied to the specific session whose token was presented.